A new hire at a logistics company opens Command Prompt on her work laptop to install Claude Code, and curl stops with `CRYPT_E_NO_REVOCATION_CHECK (0x80092012)`. She assumes the download server is down or that her laptop has no internet, so she plans to wait until tomorrow.

Waiting is the wrong response, because the server is not the problem. On Windows, that error and its relative `CRYPT_E_REVOCATION_OFFLINE (0x80092013)` show that curl did get through to the server. What failed is the certificate revocation lookup, the check that asks whether the server's TLS certificate has been withdrawn. Her network blocks that lookup, something corporate firewalls often do.

Claude Code can still be installed from that network. She can add `--ssl-revoke-best-effort` to the curl command, switch to the PowerShell installer, or use `winget install Anthropic.ClaudeCode`.